**Our lint rules ban `any`. How should I annotate a wrapper function around the Claude Messages call?**

Use the types that ship with the Anthropic TypeScript SDK. `Anthropic.MessageCreateParams` describes what goes into `client.messages.create()`, such as `model`, `max_tokens` and `messages`, and `Anthropic.Message` describes what comes out.

```typescript
const client = new Anthropic();

async function ask(question: string): Promise<Anthropic.Message> {
  const params: Anthropic.MessageCreateParams = {
    max_tokens: 1024,
    messages: [{ role: "user", content: question }],
    model: "claude-opus-5-6"
  };
  const message: Anthropic.Message = await client.messages.create(params);
  return message;
}
```

Those two aren't the only definitions: the library types every request parameter and response field. Each method, parameter and field is also documented in docstrings, which most modern editors display when you hover over the name.